**Worked example: one bug, followed through Cosmos by Harness**

This example traces a hypothetical bug through four capabilities of Cosmos by Harness, a software factory platform powered by Claude. Each stage follows what the product's Claude Marketplace listing says the capability does.

*Stage 1: "Ticket to pull request".* An engineer notices that a date displays incorrectly on a settings page and reports the bug. Assigning a ticket would start the work as well. Agents plan the change, write the code along with tests, and open a pull request, which is a proposed change submitted for review.

*Stage 2: "Review that follows through".* The listing says that every pull request gets a substantive first-pass review, so this one does too. Suppose a reviewer then leaves a comment, or one of the checks fails. In either case an agent makes the fix on the same pull request.

*Stage 3: "Pull request to production".* After review, the pull request is ready for Harness agents to test, secure and deploy. They do this under the policies, checks and approvals that the team already has.

*Stage 4: "Findings back to fixes".* Suppose that after the code ships, a regression appears, meaning something that used to work no longer does. Cosmos prepares a correction and verifies it against the required checks. The listing describes the same response for a vulnerability or a failed test that turns up after code ships.